# Design note: a table for per-user token usage rows

This note maps rows from the Claude API's Get Per-User Token Usage endpoint (`/v1/organizations/analytics/user_usage_report`, a legacy Claude Enterprise report) to columns in an existing reporting table.

**Token measures.** Four numeric fields copy across directly: `uncached_input_tokens`, `cache_read_input_tokens`, `output_tokens` and `total_tokens`. The fifth token field, `cache_creation`, is a nested object. In the example response it contains `ephemeral_5m_input_tokens` and `ephemeral_1h_input_tokens`, so it becomes two columns.

**Activity measures.** The column for `requests` must accept null, since the API can return null there. Web search counts come from `server_tool_use.web_search_requests`.

**Dimensions.** Six nullable columns hold the breakdown fields. Each is null unless the request named it in `group_by[]`.

| Column | Sample value |
|---|---|
| `model` | `claude-opus-5-5` |
| `product` | `chat` |
| `context_window` | `0-200k` |
| `inference_geo` | `global` |
| `speed` | `fast` |
| `rbac_group_id` | `rbac_group_012rppKaSVsmTo6NqRDXQXNF` |

The `rbac_group_id` column identifies an RBAC group (team) and needs care. A user in several groups contributes full usage to each group's rows, so a sum over those rows can exceed the organization's total. The true total comes from the same query without `group_by[]`.

**Time.** A row's `starting_at` (inclusive) and `ending_at` (exclusive) are RFC 3339 timestamps that bound its UTC bucket. Both come back null when the request omits `bucket_width`, so a table that needs daily history loads with `bucket_width` set to `1d`, which also requires `ending_at` in the request.

**Keys.** Grouping or bucketing spreads one user over several rows, so the user ID alone cannot be the table's key.